**Claude's long answers get cut off in my TypeScript tool runner. Can I retry with more tokens automatically?**

Yes. Watch for the stop reason `max_tokens`, then enlarge the budget up to a ceiling you choose. With the beta tool runner in the Claude TypeScript SDK, created by `client.beta.messages.toolRunner(...)`:

```typescript
const MAX_TOKEN_CEILING = 8192;

for await (const message of runner) {
  if (message.stop_reason === "max_tokens") {
    const current = runner.params.max_tokens;
    if (current >= MAX_TOKEN_CEILING) {
      break;
    }
    const doubled = Math.min(current * 2, MAX_TOKEN_CEILING);
    runner.setMessagesParams((params) => ({ ...params, max_tokens: doubled }));
  }
}
```

Because `setMessagesParams()` marks state as modified, the truncated message never enters the history, and the next iteration repeats that turn with the higher limit. For other stop reasons, this loop leaves state alone.